One workspace in each Claude Platform organization has no list of members to edit, because a member's organization role governs access to it. That same workspace keeps its name, and nobody can archive it or delete it. An administrator who runs into these fixed properties is looking at the default workspace, which every organization has.